**`anthropic.Anthropic` with `WorkloadIdentityCredentials` on AKS**

`anthropic.Anthropic`, the Python SDK client, accepts `WorkloadIdentityCredentials` through `credentials` so that an Azure Kubernetes Service (AKS) pod can call Claude with a federated identity. The class is imported from `anthropic`. In this code, `fetch_entra_token_via_federation` is the workload's function that returns a Microsoft Entra access token, and the request goes to `claude-opus-5-6`.

```python
import os

import anthropic
from anthropic import WorkloadIdentityCredentials

client = anthropic.Anthropic(
    credentials=WorkloadIdentityCredentials(
        identity_token_provider=fetch_entra_token_via_federation,
        federation_rule_id=os.environ["ANTHROPIC_FEDERATION_RULE_ID"],
        organization_id=os.environ["ANTHROPIC_ORGANIZATION_ID"],
        service_account_id=os.environ["ANTHROPIC_SERVICE_ACCOUNT_ID"],
        workspace_id=os.environ.get("ANTHROPIC_WORKSPACE_ID"),
    ),
)

message = client.messages.create(
    model="claude-opus-5-6",
    max_tokens=1024,
    messages=[{"role": "user", "content": "Hello from Azure"}],
)
```